A sampling decision made in your application carries over to the Claude API. With SDK tracing set up, the Anthropic SDK sends trace context along with the request, and that context reflects your OpenTelemetry sampler. For a trace that goes unsampled, the API emits nothing: no request span and none of its child spans, so a telemetry destination (the OTLP endpoint that receives API spans) has nothing to receive for it. The mechanism is the sampled flag in the W3C `traceparent` header, which the API reads from the request.